**How Claude Code knows what is selected in a JetBrains IDE**

When a developer highlights a function in WebStorm or has a tab open in GoLand, Claude Code receives that selection or tab with no extra step, provided the Claude Code JetBrains plugin is in use. If a particular file shouldn't be passed along this way, a `Read` deny rule keeps it out. The feature behind this automatic behavior is called selection context.